**Launch checklist for a multi-hour research agent on Claude Fable 5.1**

Run through these checks before leaving a Claude Fable 5.1 agent alone with a job that may outgrow one context window.

**The goal is clear.** Claude Fable 5.1 can handle very long tasks with little direction about method, particularly when the objective is well defined.

**The system prompt discourages early endings.** The model sometimes ends a turn with work remaining, and two additions mitigate this together. The first stops it from asking about work already requested and has it carry out the next steps it has stated. The second treats the user's request as the scope of the deliverable. Include both. Under a length limit, keep the first, which preserves most of the benefit.

**You know who compacts.** Compaction condenses a long conversation into a summary. The server-side feature already tells the model what to retain. If your own code requests the summary, you supply that guidance.

**A client-side summary prompt states its purpose.** The recommended instruction starts with these sentences:

```text
Summarize the transcript inside <summary></summary> tags. Include relevant information in the summary such that this conversation will be continued by a new context window without needing to redo work or be reprovided with relevant constraints or context.
```

**The summary records the path as well as the position.** Four of the instruction's six items cover this:

- Difficulties that came up are recorded with how they were handled or resolved.
- Approaches that were raised, tried, or set aside appear along with the reasons.
- The present state lists what has been covered, settled, or completed.
- Anything open, unresolved, promised, or expected next is carried forward.

For a research agent, the second of these notes why a dataset was rejected, so the next context window doesn't need to evaluate it again.